**So I've got this automated workflow that runs at 3 a.m. and talks to an MCP server, and obviously nobody's awake to approve anything. Is my setup weird, or did MCP just not think about this?**

Your setup is a recognized case. The core Model Context Protocol (MCP) authorization pattern expects a user to grant permission interactively, but machine-to-machine integrations have no human in the loop. Background services, CI pipelines and automated workflows like yours need to authenticate without an interactive user consent flow.

The official authorization extensions in the modelcontextprotocol/ext-auth repository address this gap. The one for machine-to-machine use is OAuth Client Credentials, which requires no user interaction. Check that your MCP client explicitly supports it, because the extension is never active by default.